**`inferenceModelPricing` and unmatched model IDs**

`inferenceModelPricing`, the per-model rate list in Claude Desktop on 3P (third-party, since version 1.37937.0), is what brings unrecognized model IDs into the Usage page's cost estimate. An ID that cannot be matched to a Claude model, such as an opaque gateway alias, is left out until this key gives it a rate. The estimate must also be on through `inferenceModelPricingEnabled`. The alias and rates below are placeholders.

```json
{
  "inferenceModelPricingEnabled": true,
  "inferenceModelPricing": [
    {"name": "acme-default",
     "inputPerMtok": 1,
     "outputPerMtok": 1,
     "cacheReadPerMtok": 1,
     "cacheWritePerMtok": 1}
  ]
}
```